Ten minutes after an Owner restricts a new document tag, Carlos, a sales operations lead, reports two things. Claude can still open a tagged price sheet, and last week's chat still contains a summary of it.

Neither is a fault in sensitivity label blocking, the beta feature for Claude Enterprise plans that blocks chosen Microsoft Purview labels. Changes to the blocklist usually reach the Microsoft 365 connector within 30 minutes, so Carlos should wait and try again. In Claude for Excel, PowerPoint, Word, and Outlook, people may need to reload or reopen the add-in.

Once the change takes effect, Claude can't open the newly blocked content. The older summary is a separate matter: content that Claude already read stays in existing chats, and adding a label to the list doesn't remove it.